**My instinct is that a demand letter naming the product, the URL and the date lands harder than a general accusation. Does the claude-for-legal cease-desist skill agree?**

It does. The cease-desist skill in the ip-legal plugin of Anthropic's claude-for-legal repository says facts should go into a cease-and-desist letter in specific form. Its own comparison is that "You sold product X on [URL] bearing the mark [Y] on [date]" beats "You have been infringing our rights." The reason it gives is short: "Adjectives tell on a thin record." In other words, leaning on descriptive language instead of concrete facts gives away that the sender has little evidence.